**Anthropic Ruby SDK 2.4.0: GA methods and `user_profile_id`**

Version 2.4.0 of the Anthropic Ruby SDK, released on 2026-11-02, added generally available (GA) methods for analytics, spend limits and RBAC (role-based access control). It also added `user_profile_id` to External Keys and to Workspaces. RBAC roles had already changed in version 1.77.0 (2026-10-07), which added `display_name` to them and deprecated `name`.